**When a Go union constructor survives the enum removal**

A union constructor that took a one-value type plus something else keeps working in Claude Go SDK v2 once you delete the `type_` argument from the call. For session events, this applies to `BetaManagedAgentsEventParamsOfUserToolConfirmation` and `BetaManagedAgentsEventParamsOfUserDefineOutcome`. For a deployment's initial event, it is `BetaManagedAgentsDeploymentInitialEventParamsOfUserDefineOutcome`. For multiagent roster entries, older v2 versions have `BetaManagedAgentsMultiagentRosterEntryParamsOfBetaManagedAgentsAgents` and `BetaManagedAgentsMultiagentRosterEntryParamsOfBetaManagedAgentsAdvisors`, which the latest version spells `BetaManagedAgentsMultiagentRosterEntryParamsOfBetaManagedAgentsAgent` and `BetaManagedAgentsMultiagentRosterEntryParamsOfBetaManagedAgentsAdvisor`. All five belong to the beta Managed Agents types.